**Q: We keep separate env files for the Team Chat API side and the chatbot side of our Zoom app. The credentials are all there, yet production fails. Should I dig into the OAuth code?**

Check the loaded configuration first. The Team Chat troubleshooting guide in the partner-built Zoom plugin (anthropics/knowledge-work-plugins) describes this situation: the credentials exist, but the wrong `.env` file is loaded.

When an app keeps per-mode env files, meaning one file for each mode, such as `project/team-chat-api/.env` and `project/chatbot-api/.env`, the runtime must load those files explicitly. The guide also advises verifying the loaded config through a health/config endpoint before debugging OAuth logic.